**Is adding a user to a Claude Enterprise group idempotent? I'd like to re-run my provisioning job blindly.**

A repeat add is rejected: `POST /v1/organizations/rbac_groups/{rbac_group_id}/members` in the Admin API returns 400 when the user is in the group already. Don't treat every 400 as harmless, though, because the same status comes back for `scim` groups, where membership is managed in your identity provider and the add is refused. The third failure is 404, returned when the user isn't yet a member of any of your enterprise's organizations. For a job that re-runs cleanly, check the group's `source_type`, skip the `scim` groups, list the group's current members, and send adds only for the people who are missing.